`us-east-1` is no longer a fallback AWS region in Anthropic's Python SDK as of version 1.0. A missing region configuration now produces an error where it once led to that default. The class with the changed behavior is `AnthropicBedrock`, so code using it under Python SDK 1.0 needs an AWS region configured. Anthropic's migration guide for the release shows before-and-after snippets for this and every other change.